Of all knowledge-work functions, the one whose members became most engaged with Claude Cowork was legal. Anthropic reported that this happened in the months after it released its first legal plugin. The claim is Anthropic's own and appears in its article "Claude for the legal industry," where it serves as the background for a much larger set of legal tools, including new MCP connectors and practice-area plugins.